A Claude model with deep science of reading expertise "would be transformative," according to Chief AI Scientist Ran Liu, who thought it could significantly enhance multiple aspects of a reading product. The idea was described as a plan rather than a finished result: to keep improving the technology with Claude, especially by training the large language model to exercise more Science of Reading expertise. Anthropic's case study attributes the plan to Amira Learning, maker of the Amira reading tutor.